A spreadsheet-cleanup agent tends to drift, so its loop slips "don't touch the header row" into each request and removes the line on the next one to keep the transcript tidy. Removing it rewrites history, and the Claude API prompt cache, which matches on an unchanged prefix, loses everything after that point.

Append the reminder as a text block after the `tool_result` blocks in the user message, and never delete it. In Python, with the last message holding the tool results:

```python
messages[-1]["content"].append(
    {"type": "text", "text": "Don't touch the header row."}
)
```

Earlier copies stay in the transcript, so each request's prompt reappears unchanged at the start of the next. This form needs no beta. Models with mid-conversation system messages also offer a turn-scoped `clear_at: "next_user_message"` system message, behind `mid-conversation-system-clear-at-2026-08-21`.